"Which setting picks the model, and where do the instructions go?" A developer at a comic-book publisher is building an agent that checks lettering scripts against the house style, and she has been hunting through the sandbox setup for both.

She is looking in the wrong configuration. In Claude Managed Agents, the hosted product where Anthropic runs the agent loop, the model and the system prompt are set in the agent config, together with the agent's tools and skills. The environment config describes the sandbox instead.

Her house-style rules therefore belong in the system prompt of the agent config, beside the model choice and the tools that the checker needs. The agent config is versioned and reusable, so those four parts form one definition that can serve many sessions. A session is a single run, such as checking one issue's script.